# Worked example: one question against the Claude Cookbook test database

Text to SQL converts a human-readable question into a structured SQL query, so that a person can use a database through natural language. The Claude Cookbook guide "Text to SQL with Claude" (September 23, 2024, Python, model `claude-sonnet-5-5`) practices on a SQLite file at `data/data.db` with two tables:

- `departments`: id, name, location
- `employees`: id, name, age, department_id, salary, hire_date

The column `employees.department_id` is a foreign key that references `departments(id)`.

Suppose a user of a chatbot asks, "What is the average salary in each location?" Salaries are stored in `employees` and locations in `departments`, so the answer requires a join along the foreign key and an aggregation. A hand-written query illustrates the target:

```sql
SELECT d.location, AVG(e.salary)
FROM employees e
JOIN departments d ON e.department_id = d.id
GROUP BY d.location;
```

The question named neither table. Bridging that gap calls for the abilities that the guide credits to Claude: it can understand context, interpret complex queries and generate accurate SQL statements. The user sees only a conversational interface, which is the more intuitive kind of database access that Text to SQL brings to applications and chatbots.

This query has a single join. An LLM (large language model) such as Claude can also generate SQL with multiple joins, subqueries and aggregations, the kind that can take a person considerable time to write. For database systems and schemas more complex than these two tables, the guide turns to RAG (Retrieval Augmented Generation). A separate technique, self-improvement, iterates on the queries that Claude outputs.